# Two MCP plans compared: reshaping `tools/call` and regenerating SDKs

The Model Context Protocol (MCP) roadmap last updated 2026-11-16 contains one plan that changes an interface and another that changes how SDKs are produced. Both are statements of current thinking rather than firm commitments.

## Changing the interface

MCP's tool calling interface has served well, in the maintainers' view, but `tools/call` permits a result to include `content` and `structuredContent` together. Server authors and client authors have both been confused by this, and implementations have diverged. The response is the "tool result shape" deliverable, assigned to the Core Primitives Working Group, which is forming during this roadmap period. It would redesign `tools/call` so that fidelity disparities among return types are resolved and structured and unstructured output are handled in a more streamlined way.

## Changing the production process

SDKs, reference servers and quickstarts for MCP are all kept up by hand. The goal is to derive more of them from two authorities, the specification and a human-reviewed conformance test suite, so that each release includes regenerating and revalidating SDKs and examples instead of being followed by repairs. The SDK Working Group's generated-artifacts experiment is the deliverable that tries this out. From the specification, the group would generate a candidate Tier 1 SDK along with its companion quickstart examples, and it would validate the two against the conformance test suite.

## What each would produce

Tool result shape aims at a redesigned interface with more consistent semantics. The experiment aims at published findings and a recommendation for the next cycle, which would say which layers should use deterministic codegen and which should be model-assisted.